Why does an agent that worked out a user's preferences yesterday show no trace of them today? In Claude Managed Agents this is the default behavior: context doesn't pass from one session to the next, and accumulated state is lost at the end of a session. To carry knowledge forward, give the session something that outlives it. That resource is the memory store, a collection of text documents available in beta, which you attach to the session.